To walk through a long member list, data engineer Mei digs into each response's array, pulls out the final element and copies its ID into the next request. The extra indexing code bothers her.

The Claude API's List Users endpoint, `GET /v1/organizations/users`, already puts those IDs at the top level of the response. `last_id` holds the last ID in the `data` list, and sending it as the `after_id` query parameter fetches the next page. `first_id` holds the first ID in the list, and sending it as `before_id` fetches the previous page.

```bash
curl "https://api.anthropic.com/v1/organizations/users?after_id=$LAST_ID" \
    -H 'anthropic-version: 2026-10-21' \
    -H "Authorization: Bearer $ANTHROPIC_API_KEY"
```

Here `$LAST_ID` is the `last_id` value from her previous response. Either field can be null, so Mei checks for that before building another request.